**Worked example: one session under Claude Code 2.1.326**

A developer opens a local terminal session of Claude Code 2.1.326 in plan mode with the `opusplan` model setting and meets four of that release's changes.

First she runs `/add-dir` to bring in a sibling folder she has never trusted. Claude Code shows the trust prompt for it. Passing the folder with `--add-dir` would have prompted in the same way, and `claude --bg` would have refused it.

Planning runs long, and automatic compaction shortens the conversation. In plan mode, 2.1.326 performs that compaction with the model that is answering her, such as Opus under `opusplan`, so it can cost more.

Work then goes to a subagent isolated in a git worktree, a separate working copy of the repository. The subagent tries a git command in Bash that can rewrite a branch shared with her checkout. Some commands of this kind are now refused for such subagents in any repository. The rule does not affect sessions, so her main session is outside it.

Later, the `ExitWorktree` tool is called to remove a worktree while a background shell command may still be running there. The tool refuses, as it would for a background subagent, unless Claude passes `discard_changes`.

Had the task led toward Claude Code's sign-in files, such as `.credentials.json`, Claude's file tools would have refused to write to them. The Bash permission check also asks before more commands reach those files.